A new team lead wants some Claude Code plugins on for herself everywhere, some for the whole team, and one for a single experiment. So far she has pasted the same lines into every settings file she could find.

The `enabledPlugins` setting, which declares the plugins that are on, can live in six sources. From weakest to strongest:

1. `--add-dir`: settings files in a directory passed with that flag, this session only
2. `user`: `~/.claude/settings.json`, her in every project
3. `project`: `.claude/settings.json`, everyone who clones the repository
4. `local`: `.claude/settings.local.json`, her in this repository only
5. `flag`: the `--settings` value given at launch, this session only
6. `managed`: managed settings, every user the policy covers

Personal favorites belong in `user`, team plugins in `project`, and the one-session experiment in `--settings`.